To turn on a terse mode partway through a Claude API conversation without touching the cached top-level `system` prompt (`STABLE_SYSTEM`), extend the message list. Using the Anthropic Python SDK, take the prior turns in `history`, add the latest `user_message`, and finish with the instruction under role `system`. Provided `MODEL_ID` supports the feature, that final entry is a mid-conversation system message.

```python
messages = history + [
    {"role": "user", "content": user_message},
    {"role": "system", "content": "Terse mode enabled - keep responses under 40 words."},
]
response = client.messages.create(
    model=MODEL_ID,
    max_tokens=16000,
    system=[{"type": "text", "text": STABLE_SYSTEM, "cache_control": {"type": "ephemeral"}}],
    messages=messages,
)
```